Paralegals at a law firm label individual Claude chats with a cost code. The developer's cost report covers only labels on projects, so someone tallies the labeled chats in a spreadsheet by hand.

Claude Platform's Usage and Cost Analytics API can include chat and session tags in a report (beta, header `analytics-usage-cost-2026-08-24`). The change is one word: `claude_apps` goes where `claude_project` was, on both the usage endpoint and the cost endpoint. The first line below groups by a tag key, and the second keeps only usage with one value:

```
group_by[]=tags.claude_apps[cost_code]
tags[claude_apps][cost_code][]=CC-4410
```

The firm substitutes its own key and value for `cost_code` and `CC-4410`. The two forms differ: the group-by value starts with `tags.`, and the filter starts with `tags[`. With cURL, the `-g` option sends the brackets as written.